`client.messages.batches.retrieve` is the Python SDK call for polling a batch in Claude's Message Batches API, and it also reveals when a cancellation is final. A canceled batch goes from `processing_status` `canceling` to `ended`, just like the final state of a batch that completes normally. It might contain partial results for requests processed before cancellation.

```python
import time

import anthropic

client = anthropic.Anthropic()

while True:
    message_batch = client.messages.batches.retrieve(
        "msgbatch_01HkcTjaV5uDC8jWR4ZsDV8d"
    )
    if message_batch.processing_status == "ended":
        break
    time.sleep(60)
```